A Claude Tag connector gives Claude a credential of its own for one of an organization's tools. A Datadog API key and a warehouse service account are two examples of such a credential. Once the connector is added, Claude can act in that tool from Slack channels. Admins are the ones who add these connectors and decide where each one applies.